# How to give Claude Code access to a folder outside the project

Claude Code's working directories begin with the one you started it in. To let Claude work with files elsewhere, such as a sibling `docs` folder, add that folder as another working directory.

**For one session,** start Claude Code with the `--add-dir` flag or run the `/add-dir` command. Directories added this way sit alongside any listed in settings.

**For a lasting setting,** list the paths in `permissions.additionalDirectories`, an array of directory paths that is unset by default:

```json
{
  "permissions": {
    "additionalDirectories": ["../docs/"]
  }
}
```

Expect file access from this, but not configuration: Claude Code does not discover most `.claude/` configuration from added directories.

**Choose the file with care.** The key works in any settings file, with these differences:

1. An entry in a project's `.claude/settings.json` has no effect until you accept the workspace trust dialog for that folder, the same condition that `allow` rules have.
2. Project and local entries come with limits on the sandbox write access they give.
3. The file matters most when `permissions.blockReadsOutsideWorkingDirectories` (Claude Code v2.1.257 or later) is on, which makes Claude's file tools refuse reads outside the working directories. Directories from `--add-dir`, `/add-dir`, user settings or managed settings count as working directories for that block. Directories added only in repository settings do not.

Repository settings means `.claude/settings.json`, and also `.claude/settings.local.json` unless git reports the local file as untracked. If git tracks it, or if the directory isn't a git repository at all, the local file is treated as repository settings. Put directories that must stay readable in your user settings, `~/.claude/settings.json`.